**Telling a worker its role, its method and its exit**

Three things are spelled out for each parallel worker in Anthropic's Python orchestration mode example for the Claude API. Its role: one agent among many in a fan-out, holding one subtask. Its method: dig in directly and use the bash tool to confirm facts, with no guessing. Its exit: a single call to `report_findings`, the custom tool that ends the task, delivering findings and omitting any account of the steps taken. All of this fits in one short string, `subagent_system`, passed to each request as `system=subagent_system`.